**The LlamaIndex `Anthropic` class with Claude Opus 5.5**

`Anthropic`, imported from `llama_index.llms.anthropic`, is the LlamaIndex class that the Claude Cookbook recipe "Multi-document agents" (published March 2, 2024) uses to create its LLM. The Python notebook passes it the model ID for Claude Opus 5.5:

```python
from llama_index.llms.anthropic import Anthropic

llm = Anthropic(model="claude-opus-5-5")
```

The resulting `llm` object is the language model for the recipe's retrieval-augmented generation pipeline, in which each document has its own ReAct agent.